**Q: Before I try onboarding our wallets with the TRES Finance plugin, can you walk me through what the upload skill does from start to finish?**

The tres-wallets-upload skill in the TRES Finance plugin for Claude Code guides Claude through seven stages, in this order:

1. Selecting the wallet type.
2. Collecting the input.
3. Validating it.
4. Showing a preview in an editable HTML table.
5. Collecting exchange credentials, which applies only when adding exchange accounts.
6. Getting the user's confirmation.
7. Creating the wallets in a batch through the TRES MCP API.

Creation in Tres Finance comes last, after the user has seen the preview and confirmed. On-chain wallets pass over the credential stage.